**Never used Terraform: is it worth adopting for Claude Tag?**

*A newcomer writes:* People keep mentioning Terraform for Claude Tag. What would it do for us, and how do I tell whether it suits our team?

*Answer:* Terraform is a tool that manages systems from configuration files. With Anthropic's Terraform provider, a change to how Claude behaves in Slack gets reviewed the same way as a change to your infrastructure.

Two signs point toward it: the rest of your configuration is already kept in Terraform, and you want to read a plan before Claude's Slack settings change. A team that operates its own pipeline should instead sync settings from version control by calling the Claude Tag API. Both routes depend on that API, which is in beta and limited to Claude Enterprise organizations.